The parser that Tomás wrote for a property-management tool assumes every item coming back from a send is a chat message. It broke the first time a leasing agent pressed the stop button.

Tomás is calling the beta Send Events endpoint for Managed Agents sessions on Amazon Bedrock (`POST /anthropic/v1/sessions/{session_id}/events`), and the `data` array in its response can carry six kinds of event:

- `BetaManagedAgentsBedrockUserMessageEvent`, a user message
- `BetaManagedAgentsBedrockUserInterruptEvent`, an interrupt
- `BetaManagedAgentsBedrockUserToolConfirmationEvent`, an approval or denial of a pending tool execution
- `BetaManagedAgentsBedrockUserCustomToolResultEvent`, a custom tool's result
- `BetaManagedAgentsBedrockSystemMessageEvent`, a mid-conversation system message
- `BetaManagedAgentsBedrockUserMCPElicitationResponseEvent`, an answer to an `agent.mcp_elicitation`

His fix is to give the parser a branch for each of these six shapes. The stop button sends an interrupt, so its response belongs to the second branch, not the message branch.